The signaling handshake is the first message a client sends in Zoom RTMS, on a WebSocket opened to the `server_urls` value from the start webhook. It carries `msg_type: 1`, `protocol_version: 1`, `meeting_uuid`, `rtms_stream_id`, `signature` and `media_type`. In the example from the Zoom plugin for Claude, `meeting_uuid` is filled from `idValue`, so a Video SDK session places its `session_id` there:

```javascript
const signalingWs = new WebSocket(payload.server_urls);
const idValue = payload.meeting_uuid || payload.session_id;

signalingWs.on('open', () => {
  const signature = generateSignature(
    CLIENT_ID, 
    idValue, 
    payload.rtms_stream_id, 
    CLIENT_SECRET
  );

  signalingWs.send(JSON.stringify({
    msg_type: 1,
    protocol_version: 1,
    meeting_uuid: idValue,
    rtms_stream_id: payload.rtms_stream_id,
    signature: signature,
    media_type: 9
  }));
});
```